**A `400` error when validating a grant credential**

A `400` response is what you get in self-hosted Claude Managed Agents if you try to validate a credential whose `auth` type is `wag`. The reason is that this type, which belongs to the beta workload authorization grants feature, is outside what the endpoint is able to test. The endpoint in question is the validation endpoint for OAuth credentials. Session events and server logs from test sessions are the way to verify a grant.